Splitting `web_search_20250305` into a name and a date is the wrong way for an Inference hooks AI security server (Claude Enterprise only) to recognize a tool. An exact comparison is right, shown here in Python on a `tool_use` block:

```python
is_web_search = block["tool_info"].get("tool_type") == "web_search_20250305"
```

A group label like `crm` isn't a stable identifier; it comes in `toolset_name`, which only some tools have and which names their server or group. The versioned string for Anthropic-defined tools, sent for every platform tool and some client tools, is `tool_type`.